Rendering code in a wine-pairing app expects whole message objects with a list of content blocks. The developer wants live text too and has started building fake message objects by hand from each fragment.

The Python SDK for Claude Managed Agents (beta) has a helper for that: `accumulate_managed_agents_event`. It takes the previous preview snapshot, or `None` if there isn't one, plus a stream event. It folds `event_start` and `event_delta` events into an `agent.message` snapshot, and the buffered `agent.message` replaces that snapshot when it arrives.

```python
match event.type:
    case "event_start":
        snapshot = accumulate_managed_agents_event(None, event)
        if snapshot is not None:
            previews[event.event.id] = snapshot
    case "event_delta":
        preview = accumulate_managed_agents_event(previews.get(event.event_id), event)
        if preview is not None:
            previews[event.event_id] = preview
```

Check the result against `None` before storing it in both cases. `previews` is a dictionary the app maintains, and the stream must be opened with `event_deltas=["agent.message"]`.